A per-turn cap on Claude's URL retrievals is not available or absolute everywhere on Claude Platform. In Managed Agents the web fetch tool comes without such a cap. Under the beta Resumable Messages feature, resuming a turn with a resumption token can push the fetch count above the configured limit. Outside those two cases, a developer who lists `web_fetch` in a Messages API request can bound how many fetches happen in a turn, and the parameter for doing so is `max_uses`.